**Comparative latency ratings for Claude models**

Comparative latency ranks a Claude model's speed relative to the current lineup. Claude Haiku 5.5 holds the Fastest rating. Claude Sonnet 5.6 is rated Fast, while Claude Opus 5.6 and Claude Fable 5.2 share the Moderate rating. These labels are relative and do not state a response time. The latency of a real request depends on how long the prompt is, how long the output is, and the thinking effort in use.